**`S3SessionStore` (Claude Agent SDK, TypeScript)**

`S3SessionStore` is the TypeScript S3 reference adapter for the Claude Agent SDK, copied into a project from `examples/session-stores/s3`. Its constructor takes `bucket` (an S3 bucket your AWS account owns), `prefix`, and `client`, an `S3Client` from `@aws-sdk/client-s3`. After it is passed to `query()` as `sessionStore`, a later call can resume the session, possibly on a different host running from a matching working directory.

```typescript
import { query } from "@anthropic-ai/claude-agent-sdk";
import { S3Client } from "@aws-sdk/client-s3";
import { S3SessionStore } from "./S3SessionStore";

const bucket = process.env.TRANSCRIPT_BUCKET;
if (!bucket) {
  throw new Error(
    "Set the TRANSCRIPT_BUCKET environment variable to the name of an S3 bucket your AWS account owns"
  );
}

const store = new S3SessionStore({
  bucket,
  prefix: "transcripts",
  client: new S3Client({ region: "us-east-1" }),
});

for await (const message of query({
  prompt: "Hello!",
  options: { sessionStore: store },
})) {
  // ...
}

// Later, possibly on a different host:
for await (const message of query({
  prompt: "Continue where we left off",
  options: { sessionStore: store, resume: "previous-session-id" },
})) {
  // ...
}
```